Who started a given Smart Report (an aggregate analysis of organization usage), and were they acting as an organization admin or as a delegate with a limited reporting scope? The Claude Compliance API answers both on the `claude_insights_report_triggered` activity from `GET /v1/compliance/activities`. The member's ID is in `requester_account_id`, and the admission route is in `admission_arm`, which takes `"admin"`, `"delegate"` or `"unspecified"`. Both are optional and are unset on older events that predate them. A fragment of such an activity:

```json
{
  "type": "claude_insights_report_triggered",
  "requester_account_id": "user_01HX...",
  "admission_arm": "delegate"
}
```